# Worked example: reading a tunnel certificate response

An administrator registers a CA certificate for an MCP tunnel through the Claude Admin API's Create Tunnel Certificate endpoint, `POST /v1/organizations/tunnels/{tunnel_id}/certificates`. The endpoint is in beta and deprecated, with `/v1/tunnels` on the Claude API as its successor. A successful call returns a `BetaOrganizationTunnelCertificate` object, shown here with illustrative values:

```json
{
  "id": "tcrt_01JmWq4ZxnBvR7tKpY2sLdH9",
  "archived_at": "2024-11-01T23:59:27.427722Z",
  "created_at": "2024-10-30T23:58:27.427722Z",
  "expires_at": "2024-10-30T23:58:27.427722Z",
  "fingerprint": "9f86d081884c7d659a2feaa0c55ad015a3bf4f1b2b0b822cd15d6c15b0f00a08",
  "tunnel_id": "tnl_01Hx9Kp2RtQvMn3sWbYdLcF8",
  "type": "tunnel_certificate"
}
```

Two different IDs appear. `id` belongs to the Tunnel Certificate itself, while `tunnel_id` points to the Tunnel it is registered against. The `type` field never varies for this object and always reads `tunnel_certificate`.

The three timestamps are RFC 3339 datetime strings, and each answers its own question. `created_at` says when the certificate was registered. `expires_at` says when it expires, and it is `null` for a certificate that does not expire. `archived_at` says when it was archived, and it is `null` for a certificate that is not archived. In this sample `archived_at` holds a date, so the object describes an archived certificate.

The long string in `fingerprint` is the SHA-256 fingerprint of the certificate, written in lowercase hex.

The object describes the CA that Anthropic uses to check the gateway. On terminating the inner TLS session, Anthropic verifies the gateway's server certificate against the CA certificate that was registered for the tunnel.